The organization admin portal in Claude for Government applies most changes immediately. Three actions reach the affected user on their very next request: changing the user's seat tier, updating a spend limit, and resetting the user's rate limits. "Most" is not "all", and when settings on the Config page reach users' Claude applications is a separate question.